How often does Claude ask for a price history and an inspection report together? The product manager of a used car marketplace wants a number, and the developer also needs to send each request to the right backend.

Both needs are met by filtering the Claude API response. In the Python SDK, blocks in `response.content` whose `type` is `"tool_use"` are Claude's tool calls, and more than one such block means that Claude called tools in parallel.

```python
tool_uses = [block for block in response.content if block.type == "tool_use"]
if len(tool_uses) > 1:
    print("Parallel tool calls detected")
for tool in tool_uses:
    print(tool.name, tool.input, tool.id)
```

`name` tells the code which tool to run and `input` holds the arguments. `id` labels the result, going into the `tool_use_id` of the matching `tool_result`.